Comparing six vendors' documentation, or digesting a stack of long reports, can crowd an agent's context window with raw text. The reading can be handed to subagents that work side by side, each starting from a fresh context and sending back only a report, so the lead agent's context stays small. Parallel research and bulk reading of this kind are good fits for multiagent sessions in Claude Managed Agents (beta), where the lead is called the coordinator.